Claude's text editor tool, through which the model views and modifies text files, is client-side: it runs in the developer's own environment. Its data handling status covers `/v1/messages` requests that include the `text_editor` tool. Those requests are eligible for HIPAA readiness. They are eligible for zero data retention as well, with one qualification, which is that restrictions apply to Covered Models. The HIPAA status is listed simply as Eligible.